**Our team just got a Claude API account and we'd love to try Claude Mythos 5.2. Can anyone call it? We also run some workloads on AWS and Google Cloud, so where can we get Claude Fable 5.2?**

Having an account isn't enough for Claude Mythos 5.2 (`claude-mythos-5-2`). Only organizations verified through Anthropic's verification programs, such as the Cyber Verification Program, can use it.

Claude Fable 5.2 (`claude-fable-5-2`) is offered on these platforms:

- the Claude API
- Amazon Bedrock (`bedrock-runtime`)
- Claude Platform on AWS
- Claude Models on Google Cloud (Anthropic managed)
- Claude Models on Google Cloud (Google managed)
- Claude in Microsoft Foundry

That gives you two routes to Claude Fable 5.2 on AWS and two on Google Cloud.